Output from a Claude model such as "claude-haiku-4-5" can end in three ways when called through the Anthropic API. It may run into the generation limit set in the request, it may finish on its own by producing an end-of-sequence token, or it may reach a phrase defined in advance as a stopping point. These conditions are called max tokens reached, natural ending, and stop sequence, and Claude checks them after every token, the chunk of text it generates at each step.